**`row.cost.amount` is measured in cents**

`row.cost.amount` is the Python SDK attribute for a row's cost in a Usage and Cost Analytics API report with chat and session tags, and its unit is cents, not dollars. A label on the output keeps the unit visible. Here `rows` comes from `client.beta.organization.analytics.cost.list`:

```python
for row in rows:
    print(f"{row.cost.amount} cents")
```

These reports, which cover projects plus tagged chats and sessions, are in beta for eligible Claude Enterprise organizations.